**How to write the Plant context block in Claude for Manufacturing**

These steps follow `config-profile.md`, the profile contract in the onboarding skill of the Claude for Manufacturing plugin.

1. **Write to the right place.** The `## Plant context` block goes in the file at `profile_path`. It never goes in the export folder, a shared or synced folder, or a file that a repository commits. State the path it was written to.

2. **Carry over an older profile.** One may live in `CLAUDE.local.md` or in the project's memory. A reconfigure reads it from there and writes the new files.

3. **Fill in the fields.** The template shows profile version 2 with example values:

```markdown
## Plant context

- **Profile version:** 2
- **Configured:** 2026-09-08
- **Company:** Example Manufacturing
- **Sites:** Fairview (default) - Brantford
- **Connectors live:** Microsoft 365, Oracle NetSuite
- **Connectors not live:** Autodesk Fusion
- **Export folder:** Shared Documents/Plant Exports
- **Export refresh:** nightly, lands by 02:00 local
- **Standards certified to:** ISO 9001:2015, AS9100D
- **Templates on file:** NCR form, 8D format
- **Templates missing:** quote layout, supplier RFQ package, trade study memo
- **Report depth:** full
- **Rates:** see Commercial rates - state per rate, values shown only on internal artifacts
- **Gaps open:** 4
```

4. **Add the `### Systems` lines.** Write one line per category, such as ERP, CAD, CMMS or Documents, naming whatever system the plant uses. Give each a state of `live (supported)`, `live (custom)`, `file` or `none`. Reserve `live (supported)` for Microsoft 365, Oracle NetSuite, Infor M3 and Autodesk Fusion. Any other system is `file` until the `custom-connector` skill connects it, after which it is `live (custom)`.

5. **Rebuild the page instead of editing it.** The file is authoritative. The private setup page holds a byte-for-byte copy of it plus a readable view, and `plant_setup.py render` regenerates that view.